**Could a monitoring bot on Claude Platform on AWS be limited to a session's basic details, without seeing what was said in it?**

The action that reads session metadata, `GetSession`, also reads the conversation. It authorizes `GET /v1/sessions/{id}` and these GET routes beneath it:

```text
/events
/events/stream
/resources
/resources/{id}
/threads
/threads/{id}
/threads/{id}/events
/threads/{id}/stream
```

The event stream is the session's conversation history, and the thread routes expose each thread's events. Once your bot is granted `aws-external-anthropic:GetSession` in IAM, it can read all of that along with the session's resources, so treat the grant as access to full transcripts.